**Locating Agent SDK session data in Redis**

To find a session's main transcript in Redis, read the list at `{prefix}:{project_key}:{session_id}`, where each element is one JSON entry. Subagent transcript entries sit in separate lists, `{prefix}:{project_key}:{session_id}:{subpath}`. The subpaths that exist under a session are recorded in the set `{prefix}:{project_key}:{session_id}:__subkeys`. A zset (sorted set) named `{prefix}:{project_key}:__sessions` maps each session_id to its mtime, the modification time in milliseconds. This four-key layout belongs to `RedisSessionStore`, the example `SessionStore` adapter for Redis in the Claude Agent SDK for Python.